# Five questions newcomers ask about Claude Managed Agents environments

**What does an environment hold?**
It holds the configuration of the sandbox in which an agent runs. An environment is created one time, and every later session points to it by ID.

**If two sessions use the same environment, do they run in the same container?**
No. They share the configuration, and each session receives its own isolated sandbox, which is a fresh Linux container.

**What does `"type": "cloud"` mean, and is there another option?**
The `cloud` type configures cloud sandboxes. Teams that want sandboxes to run on their own infrastructure use self-hosted sandboxes instead.

**Is the feature generally available?**
Claude Managed Agents is in beta, and that includes cloud environments. The beta header is `managed-agents-2026-04-01`. Three platforms offer it, each with beta status: the Claude API, Claude Platform on AWS, and Claude Models on Google Cloud (Anthropic managed).

**Does a fresh container per session mean that nothing is retained?**
It does not. The container is new for each session, but the session itself is a stateful resource, and its transcript persists until you delete it. Managed Agents is not eligible for zero data retention (ZDR). The one exception is self-hosted Managed Agents under Legacy ZDR, so a `type: cloud` environment falls outside ZDR.